Guidance written for one Slack channel has no effect when someone talks to Claude in a different channel or in a DM, because Claude doesn't read it there. Inside the channel itself, three written sources come together: the `CLAUDE.md` of each repository Claude clones, the instructions attached to every bundle (a grouping of access) that applies to the channel, and the custom instructions joined from the **Slack**, workspace and channel scopes. Claude Tag reads these sources in a channel.